# Troubleshooting Code sessions in Claude Desktop on 3P: missing or restricted features

**`/loop` does not schedule recurring work.** Check `scheduledTasksEnabled`. At `false`, Code sessions launch without Claude Code's in-session scheduling tools, which `/loop` needs for recurring work. No scheduled task starts in either tab, and Code hides its scheduled-task list. Tasks saved on the device are the exception: they remain listed until the user deletes them.

**A built-in tool is gone.** Tools named in `disabledBuiltinTools` are removed from Code sessions, apart from a web tool that the administrator removes only outside Code. If the tool is not in that list, the inference provider may be the cause, because unsupported tools are dropped automatically. WebSearch on Amazon Bedrock is one such case.

**A file blocked by a `Read(…)` rule was reached through the shell.** A `Read(…)` rule in `disabledBuiltinTools` covers Claude's file tools, but it applies to shell commands only in part.

**A tool asks for approval every time.** That is the effect of `builtinToolPolicy` setting the tool to `"ask"`: each call in a Code session requires approval. Rules scoped to arguments, such as `Bash(curl *)`, travel differently. The app applies them as managed policy instead of passing them directly to the Claude Code process as an always-applied key.

**Plugins stopped updating on their own.** One possible cause is `disableNonessentialTelemetry`. Along with `disableEssentialTelemetry`, it disables Claude Code's crash reporting and usage telemetry to Anthropic, as in the Claude tab, and it additionally halts automatic plugin updates in local Code sessions. Updates continue only when a user sets Claude Code's `FORCE_AUTOUPDATE_PLUGINS` variable.